**Q: I run IT at an Enterprise customer. Desktop extensions run on employees' laptops, so I figured we'd have no oversight once they're installed. True?**

That's not the case. Claude desktop extensions, which are local MCP servers packaged with MCPB (MCP Bundles) that run inside the Claude desktop app, do run locally with the user's permissions. Even so, Enterprise organizations get full audit capability for them, and administrators can revoke an extension. There are controls over installation as well: on Team and Enterprise plans, the organization can upload its own extensions and limit which ones members can install. An organization can also turn extensions off, which removes **Extensions** from settings.